**Archiving a Claude Managed Agents vault from Java**

To archive a vault of MCP server credentials in Claude Managed Agents, a Java program needs the vault's ID, which starts with `vlt_`. No params builder is involved in the call. With the Anthropic Java SDK, pass the ID straight to the `archive` method on `client.beta().vaults()`, which is part of the beta API. The example creates a vault and then archives it.

```java
var vault = client.beta().vaults().create(VaultCreateParams.builder()
    .displayName("Alice")
    .build());

client.beta().vaults().archive(vault.id());
```